# Code review: a `relevance` block for a Claude Code plugin

A pull request adds this block to a plugin's `marketplace.json` entry so that Claude Code suggests the plugin when a session matches its signals:

```json
"relevance": {
  "signals": {
    "hosts": ["https://registry.terraform.io"],
    "fileRead": ["**/*.tf"],
    "manifestDeps": [
      { "file": "^package.json", "pattern": "\"<SDK_PACKAGE>\"\\s*:" }
    ]
  }
}
```

**`hosts`:** Remove `https://`. `claude plugin validate` rejects a `signals.hosts` entry that carries a scheme, port, or path. Write `registry.terraform.io`.

**`fileRead`:** The field is named `filesRead`. The validator lists unknown keys under `relevance` and `relevance.signals` only as warnings, so the typo is easy to overlook. It also flags `relevance` when the value isn't an object, which doesn't apply here.

**`manifestDeps.file`:** The path this expression is tested against is typically absolute, so the `^` anchor is at the wrong end. Anchor with `$`. Claude Code doesn't normalize separators for this signal, and Windows paths arrive with backslashes, so accept both kinds. Escape the dot too:

```json
{ "file": "[/\\\\]package\\.json$", "pattern": "\"<SDK_PACKAGE>\"\\s*:" }
```

Here `[/\\\\]` matches a forward slash or a backslash, `\\.` is a literal dot, and JSON requires each regex backslash to be written twice.

**`manifestDeps.pattern`:** This is correct, provided `<SDK_PACKAGE>` becomes the SDK's npm package name in its exact case. Both values are JavaScript `RegExp` source strings, but `pattern` is case-sensitive against the file's contents while `file` is case-insensitive against the path.

**Before merging,** run `claude plugin validate ./my-marketplace` in a shell against the marketplace directory. Findings name the field path, and the run closes with `Validation passed`, `Validation passed with warnings`, or `Validation failed`.